"Describe an app and Caffeine builds, deploys, and hosts it — no servers, no setup." That line sums up an offer aimed at people who want an app made from a description without arranging servers themselves. It is the tagline of the Caffeine connector, whose entry in the Claude marketplace sits at claude.com/marketplace/plugins/caffeine and carries an "Add to Claude" link.